If git tracks the `settings.local.json` file that a new allow rule would be written to, Claude Code keeps that rule only until the session ends. A rule that appears to contain a secret gets the same session-only handling and isn't saved. This is how the "don't ask again" choice works after the change made in Claude Code 2.1.323.